Before every site visit, a field service technician sat at her laptop, asked Claude about company procedures, and emailed the answers to herself so that she could read them on her phone. She believed that the company-wide search worked only in a browser.

The emailing step is unnecessary. Enterprise search, the "Ask Your Org" project on Claude Team and Enterprise plans that searches an organization's connected tools, is available wherever regular projects are. It is fully functional on the Claude web app, on Claude Desktop, and on Claude Mobile for both iOS and Android. At a customer's site she can open the project in Claude Mobile and ask, for example, "How do I submit an expense report?" The project has to be set up by an Owner first, and she needs to have authenticated with the connected apps.